**Why does `between_tools` fail after switching from Sonnet 5.5 to Opus 5.6?**

*I changed only the model ID to `claude-opus-5-6`, and now my Messages API calls come back with a 400. The request still has `"thinking": {"type": "between_tools"}`. Is that the cause?*

Yes. On Claude Sonnet 5.5, the `between_tools` thinking type turns off up-front thinking. Claude Opus 5.6 doesn't accept that type and answers with a 400 error.

You have two ways to repair the request. One is to delete the `thinking` field entirely. The other is to keep the field and change its type:

```json
"thinking": { "type": "adaptive" }
```

Both choices leave adaptive thinking on, because Claude Opus 5.6 thinks on every request.